**Making every repeated call different**

Amara built a Model Context Protocol (MCP) tool that accepts a message, and she wants to call it many times over with a different message on each call. Editing the field by hand and clicking again is far too slow.

The load testing feature in the MCP Inspector web client covers this. On the Tools screen she selects the tool, and the **Load test** button sits beside **Execute Tool**. Each call in the run sends whatever arguments are currently in the tool's form, so she has to fill in the form before starting.

For variety she uses a placeholder, a marker inside a value that the Inspector fills in per call. Typing this as the message gives each call a distinct value:

```text
load {{seq}}
```